**I thought revoking an MCP tunnel connect token in Claude Enterprise killed its connections instantly. How long do they really last?**

Revocation treats new and existing connections differently. A revoked connect token is blocked from opening any new connection. Connections that it already had open take longer to close: they end within about 5 minutes in normal conditions. If Anthropic's token check is having an outage, the limit is 1 hour.

You don't need to pause your leak response for that window. After an Owner selects **Revoke** for the token under **Connect tokens** on the tunnel's page, go straight on to checking the tunnel's certificates and tokens without waiting for the open connections to end.